Cleaning up conversation logs seemed harmless: a market-research agent's developer skipped storing any Claude reply that was blank or had been cut short by the length limit. Soon, chats with long survey crawls started failing, though each crawl update had been sent on its own turn.

Leaving out a response, whether it was empty or `max_tokens` cut it off, can leave two results for one tool call with no response from Claude between them in `messages`. The Claude Messages API then returns the 400 error `each tool_use must have a single result`. With async tools, where one call can receive several results, two progress updates sent in a row cause the same error.

To diagnose it, find the pair of `tool_result` blocks for that call with no Claude response separating them. The fix depends on whether the older one is the first running result, a progress update, or a final result.